# Choosing between `.with_raw_response` and `.with_streaming_response` in Python

The Anthropic Python SDK has two wrappers that expose the HTTP response of a Claude API call. Both let you read headers, for example with `response.headers.get("request-id")`. They differ in when the response body is read.

**Choose `.with_raw_response` when you want headers or metadata next to the usual result.** You reach it as a property of a resource or of the client, as in `client.messages.with_raw_response.create(...)`, and `response.parse()` returns what `messages.create()` would have returned. The full body is read when the request is made, unless the method streams its result, as with `stream=True`.

**Choose `.with_streaming_response` when you want to consume the body yourself.** Reading waits until you call a reading method:

| How you want the body | Methods |
| --- | --- |
| All at once | `.read()`, `.text()`, `.json()` |
| In pieces | `.iter_bytes()`, `.iter_text()`, `.iter_lines()` |
| As the object that the method returns | `.parse()` |

This wrapper has to be used as a context manager, which is what ensures that the response is reliably closed:

```python
from anthropic import Anthropic

client = Anthropic()

with client.messages.with_streaming_response.create(
    max_tokens=1024,
    messages=[{"role": "user", "content": "Hello, Claude"}],
    model="claude-opus-5-6",
) as response:
    print(response.headers.get("request-id"))

    for line in response.iter_lines():
        print(line)
```

**Adjust the syntax on the async client.** Open the streaming response with `async with`, loop over the `iter_` methods with `async for`, and await the remaining methods.